**Q: Open Targets Platform: target and disease data only, correct? Nothing on drugs or variants?**

No, it covers more than that. The Open Targets listing in the Claude marketplace says that, in addition to building and scoring target-disease associations, the Open Targets Platform integrates relevant annotation information about these kinds of entity:

- targets
- diseases/phenotypes
- drugs
- variants
- GWAS and molecular QTL studies
- credible sets

Drugs and variants therefore both appear by name, next to the two study types and the credible sets. The listing adds that the platform integrates the most relevant relationships of these entities as well, so the annotations come with information about how the entities connect.